**Same typed follow-up, two outcomes**

After a tool call finishes, a user types "And tomorrow?" into a Claude API conversation that uses thinking and prompt caching. Some models respond by dropping all earlier thinking blocks from context and invalidating the cache. Others keep that reasoning in the cached prefix by default, so the cache still holds. The second group is made up of all Claude Fable and Claude Mythos models, Claude Haiku 5.5, Sonnet models from Claude Sonnet 4.6 on, and Opus models from Claude Opus 4.5 on. Any model outside that list belongs to the first group.